A real estate brokerage on Claude Enterprise is building a back-office tool with three steps: read the reporting categories, find the IDs of claude.ai projects, and write an office code onto each one. The developer has to tell the primary owner which permissions the credential needs.

The tool works with project tags (beta), labels such as `cost_code` set to `CC-2075`, and it authenticates with an Enterprise Admin API key. The scopes follow the kind of request. `GET` requests, such as listing tag keys, need `read:project_tags`. `POST` requests need `write:project_tags`. If the tool fetches project IDs from the Analytics API, the key also needs `read:analytics`. The brokerage's tool does all three, so the developer asks for all three scopes when the key is created, because a scope can't be added to an Admin API key later.